**Q: I'm new to fundraising work and trying to follow the Claude Academy nonprofit tutorial about AI policy. Does the development associate hook up her tools and upload the donor list right away, or does something happen before that?**

Something happens before that. In "Claude for nonprofits in action: AI policy," she holds off and asks first, because she takes care with donor information. Claude looks at her organization's own AI use policy and tells her what it says. Only after hearing that does she connect the tools and share the donor list with Claude. With the list in hand, Claude writes a draft thank-you letter for every donor on it.